Priya's team at a logistics firm built an MCP server that lets dispatchers look up truck assignments by asking Claude. They are about to host it at a public URL, and a colleague argues that no extra protection is needed, since every dispatcher already signs in to the Claude app.

That reasoning leaves the server open. Signing in to the Claude app doesn't protect an MCP server. Anyone who finds the URL can call the server's tools from a script without going through Claude at all.

The server needs its own sign-in, formally called authentication, and Priya should decide on it before hosting. Authentication keeps outsiders from calling the tools, and some kinds also tell the tools which person is using Claude. An API key blocks outsiders, while OAuth blocks them and also identifies each user.